**Q: I run a small nonprofit and just started using Claude. Is there anything that would let me look for grantmakers without leaving the chat?**

Yes, Kindora Funder Discovery is built for that job. It is a plugin listed on the Claude marketplace, and its tagline is "Find funders who support causes like yours." The listing names nonprofit leaders as its audience and describes the goal as making funder research a native part of their AI workflow, so the search for funders happens directly from Claude. The marketplace page has an "Add to Claude" button. Among the tools that the plugin lists are search_funders, get_funder_profile and get_foundation_grants.